**Can Anthropic fix an age reported by the app store?**

*Question:* I'm an adult, but the Claude mobile app is treating me as under 18. Surely Anthropic can just edit my age on their end?

*Answer:* Anthropic can't make that edit. The under-18 identification comes from the App Store or Play Store on your device and is based on your app store account information. Anthropic has no access to that account information and cannot change it, so it cannot correct the age the store reports to the Claude mobile app. Your age details are managed through your Google account or Apple Account, and a mistaken age has to be raised with the support team for your device.